**`add` and `remove` in the Anthropic Rust SDK's organization API**

The method names `add` and `remove` take the place of `create` and `delete` on several nested accessors. They appear on `client.organization().federation().rules().workspaces()` for a federation rule's workspaces, on `client.organization().service_accounts().workspaces()` for a service account's workspaces, and on `client.organization().workspaces().members()` for the members of a workspace. The first two accessors take `WorkspaceAddParams` and `WorkspaceRemoveParams`, while the members accessor takes `MemberAddParams` and `MemberRemoveParams`.

```rust
// params: WorkspaceAddParams
client.organization().federation().rules().workspaces().add(params).await
```